A football statistics bot built on the Claude API has a match-database tool, and its test suite passes nearly every case. Reading the logs, the developer finds many passing runs in which the tool was never called. The questions ask about famous finals and star players.

This eval (a scored set of test cases) is meant to test tool use, but cases about real, named entities can be answered from parametric memory, the knowledge a model carries from training. A pass then says nothing about whether the model did the intended work.

The fix is in the choice of subjects. They should be obscure or synthetic enough that recall alone cannot carry the case. The developer loads the test database with an invented league, made-up clubs and fictional scorelines, then rewrites the questions around them, so a correct answer has to come through the tool.